Each data need in Claude Enterprise maps to a different interface. Getting Claude Cowork events into existing observability tools calls for OpenTelemetry. Working with one member's spend limit, or with members' requests for a higher limit, is done through the Spend Limits API. Token usage and cost broken down by model or other dimensions come from the Usage and Cost Analytics API. Engagement, adoption and cost figures come from the Analytics API, which the Primary Owner alone can enable and issue a key for.